Say a Claude Managed Agents agent has a custom tool that runs tests, and the Go SDK should execute it with no idle timeout in effect. Build the tool with `toolrunner.NewBetaToolFromJSONSchema`, reusing the name that it has on the agent, and put it in a `[]anthropic.BetaTool`. Express "no idle timeout" as `anthropic.Ptr(time.Duration(0))`, because the setting is passed by pointer.

```go
Tools:   []anthropic.BetaTool{runTests},
MaxIdle: anthropic.Ptr(time.Duration(0)), // no idle timeout
```

Both fields belong to `anthropic.SessionToolRunnerOptions`, the options value for the session tool runner that `client.Beta.Sessions.Events.NewToolRunner` creates.